The clinical-trial-protocol skill, in Anthropic's anthropics/healthcare GitHub repository, includes a Step 4 reference file named `04-protocol-operations.md`. Among other parts of a protocol, that file tells Claude to draft Section 10.4 "Future Use of Stored Specimens and Data" (30 lines), Section 10.5 "Key Roles and Study Governance" (40 lines) and Section 10.6 "Safety Oversight" (50 lines). Protocols produced by the skill are preliminary only. They do not constitute an official determination or approval by the FDA or by an institutional review board (IRB).